**Q: How do I know whether my project is a good candidate for RAG with Claude?**

Retrieval Augmented Generation (RAG), which chunks documents and sends Claude only the relevant pieces, fits best when you have large documents or document collections and users ask specific questions that need only portions of the content. A question about one company's risk factors in a long financial report is a typical case. RAG demands preprocessing work, and that complexity pays off in three situations: when you need to scale beyond what fits in a single prompt, when you want faster responses, or when you are managing costs across many queries.